**Q: My understanding is that an agent using the Saily MCP server can only find an eSIM plan, and the user always has to pay on Saily's website. Is that right?**

No, the website is one of the options and not a requirement. Through the Saily MCP (Model Context Protocol) server, which is listed as a plugin in the Claude marketplace, agents can search plans, create checkout sessions and complete purchases. Those purchases use Shared Payment Tokens (SPT) via Stripe's agentic commerce infrastructure. Alternatively, users can be redirected to the Saily website and complete checkout there directly. A Saily eSIM data plan can therefore be bought by the agent with SPT through Stripe, or by the user on Saily's site.